**Q: I haven't made any skills, yet Claude seems to have some for spreadsheets. Where do skills in Claude Desktop for Claude for Government come from?**

There are three sources. A skill is a set of instructions, sometimes with scripts and resources, that Claude loads for a matching task, and in Claude for Government yours can be:

1. Skills that you create or upload yourself.
2. Skills bundled in plugins that your administrators deliver, which arrive together with the plugin.
3. Skills that ship with Claude Desktop for common document tasks, such as working with spreadsheets and presentations.

The spreadsheet behavior you noticed fits the third group. Those skills come with the app, and Claude loads them automatically when a task calls for them.